In a pharmacy-shelf label generator, a free preview and a customer-paid bulk run both call the Claude API. The developer is adding customer billing to the bulk run and wonders whether the preview code must change too.

The feature involved is Linked billing, which lets customers link their organizations to an app so that Anthropic charges them for requests billed to them. It is available in beta on the Claude API, and its beta header is `user-profiles-billing-2026-10-01`. Only requests that send `billing_policy` need that header. If the bulk run sends `billing_policy`, it must carry `user-profiles-billing-2026-10-01`. The preview requests, which don't send `billing_policy`, need no such header. Endpoints, parameters and behavior can change during the beta.